Two scopes per endpoint, and never an unsuffixed one: that is what a developer finds when looking up a Zoom Phone endpoint for monitoring groups or outbound calling. One scope ends in `:admin` and the other in `:master`. Each string has four colon-separated parts: `phone`, an action (read, write, update or delete), a resource name and the suffix, as in `phone:write:site_outbound_calling_rule:master`. This pattern, `phone:<action>:<resource>:<admin|master>`, holds throughout the Monitoring Groups and Outbound Calling tables of `granular-scopes.md`, the Zoom plugin's granular OAuth scopes reference in anthropics/knowledge-work-plugins.